**Doesn't the server need to hear that my call failed?**

*I figured the Claude Messages API tracks running async tool calls somewhere, so I fire a request the moment I abort one. A colleague says that's wasted. Who's right?*

It depends on whether the conversation continues, but your premise is off: the API reads a call's state only from the conversation that you send.

If you've stopped work on the conversation, your colleague is right. Store the `failed` result in `messages` and send nothing. It takes effect the next time you send that conversation.

If you're ending just one call while the conversation goes on, include the `failed` result in your next request. In both cases, stopping the underlying work is up to your own code.